**Which conversation your phone's messages reach**

Messages sent from a device connected through Claude Code Remote Control go to whichever conversation is open in your terminal, and new replies come from it. That conversation changes when you switch with `/resume` or pull in a cloud session with `/teleport`. The device then lacks the new conversation's earlier history, and after `/resume` it also lacks the title. Getting back to the original conversation from the device takes another `/resume` in the terminal. One exception exists from v2.1.324: a share link on the session, or an inability to check for one, disconnects Remote Control at the switch.